**Retrospective: the morning Claude went quiet in #support (a hypothetical rollout)**

*Background.* A Claude Enterprise organization on a Slack Enterprise Grid wanted Claude Tag, which puts Claude in Slack, limited to six approved channels. Since any member can invite Claude to a public channel, the plan was to enable those six through the Claude Tag API (beta, Claude Enterprise only) and make off the default.

*What went wrong.* The organization owner switched off **Enable Claude Tag in Slack** before the platform team had enabled anything. That procedure turns Claude off in channels that are in use, and #support was one of them.

*Recovery.* The team set up #support with `enabled` set to `true` (the field is `Enabled` in C# and Go). The channel had been set up earlier, so its other settings survived the request. For a second, brand-new channel, the team waited a day to attach its Bundles, the named sets of access that a channel needs, and Claude's first session there lacked its tools.

*The sequence that should have run.*

1. Set up every approved channel with `enabled` as `true`, attaching its Bundles immediately afterward.
2. Have the owner turn off Claude Tag read-only mode if it is on.
3. Have the owner turn off the default at https://claude.ai/admin-settings/claude-tag/channels/slack.
4. Have the owner turn read-only mode on, so people can't enable Claude by hand.
5. Clear `enabled` on each workspace and unapproved channel that stores `true`.

Steps 2 to 5 are performed once.

*Open risk.* One approved channel is shared across the Grid. Even in the correct order, these steps might turn Claude off there. The team assigned someone to read "Limit Claude Tag to specific channels" in the Claude Tag documentation, which covers a Grid's shared channels.